A brewery group's developer built an inventory MCP server that Claude Enterprise reaches through an MCP tunnel. Because the identity provider is private, the plan is to type the sign-in URLs into the connector's settings and leave the servers' metadata alone. The company's Owner starts filling in the form and asks why the client choice just changed on its own.

The setting in use is **Tunnel OAuth configuration**, a connector setting that holds the OAuth endpoint URLs. When the Owner turns it on, the form selects **Your own OAuth client**, which explains the change.

With Tunnel OAuth configuration, the client comes from one of two places: dynamic client registration, or your own OAuth client, meaning one registered with the authorization server. For its own client, the brewery registers one, sets the callback URL to `https://claude.ai/api/mcp/auth_callback`, and records the client ID.